# Questions and answers on revising an Agent Skill after evals

**I changed my skill to fix one failing test case. Should I rerun only that one?**
No. The improvement loop for an Agent Skill reruns all test cases, and stores the results in a fresh `iteration-<N+1>/` directory. The full sequence starts by giving the eval signals and the current `SKILL.md` instruction file to an LLM for proposed improvements. You then review and apply the changes, rerun everything, grade and aggregate the new results, review with a human, and go around again.

**Which test cases deserve attention first?**
Concentrate on the ones where the human reviewer made a specific complaint. That works only if the comments are actionable. A note like "The chart is missing axis labels" identifies something to fix, whereas "looks bad" gives nothing to work from.

**Can I just add a rule that handles the exact example that failed?**
A narrow patch is the wrong fix. Real use will bring many prompts that differ from the test cases, so generalize from the feedback and correct the underlying issue. If one sales chart lacked axis labels, the change should cover charts in general and not that single file.

**Is there a tool that does the repetitive parts?**
The `skill-creator` Skill automates much of the workflow, though not all of it. It covers running the evals, grading assertions (the pass/fail statements about each output), aggregating benchmarks, and laying out results for a person to review. It is available at https://github.com/anthropics/skills/tree/main/skills/skill-creator.